Cleanup is the last step in testing sign-up from your connector, the feature of the signing in with Claude beta that offers **Continue with Claude** to people adding a connector. It has three parts: remove the connector from Claude, delete the account that the test created in your product, and log out.